ZDR eligibility for the text editor tool, the Claude Platform tool with which Claude views, creates and edits files, is listed as eligible. ZDR stands for zero data retention. One caveat accompanies the status: restrictions apply to Covered Models. The tool is also client-side, which means that it runs in the developer's environment and the developer's code executes its commands.